Forms, approvals, decisions and AI agent steps are parts of an Automation Anywhere Process, and a Process can call API Tasks as well as TaskBots for Windows/macOS. Building such Processes, together with AI Skills, AI Agents, Document Automation and schedules, is the range of work claimed in the Claude marketplace listing for the plugin called Automation Anywhere Code.